Rafael writes automated tests for an MCP server and notices that nothing he runs checks what happens when a connection drops and comes back. He wants such a check added to the shared tests that MCP implementations are measured against, and he assumes the transport group can simply merge it.

The MCP Transports Working Group does not own the MCP conformance suite; its charter lists that ownership as out of scope. The suite belongs to the maintainers of the Conformance Testing project. What the Transports group does is contribute transport scenarios and requirements to that project, in coordination with its maintainers.

Reconnection is a transport topic, so Rafael can reasonably raise his scenario with the Transports group as something for it to contribute. He should expect the suite itself to stay in the hands of the Conformance Testing maintainers.